**Decision record: why Armanino chose Claude on Amazon Bedrock**

**Context.** Armanino, among the largest US accounting firms, uses Claude on Amazon Bedrock in audit, tax and consulting work to reduce manual tasks, communicate better with clients and innovate faster. Anthropic's customer case study reports the reasoning behind that choice, and the judgments of model quality below belong to Armanino's staff.

**Criterion 1: fit with existing systems.** The firm's modern serverless architecture was already on AWS. That made Bedrock a natural place to deploy AI applications, and Armanino's comparison covered the models available there.

**Criterion 2: tone suited to clients.** Product Manager Maliq Lawrence led a formal evaluation of the models on Bedrock. Many of the other large language models (LLMs) that the firm evaluated, he said, produced responses too robotic for its use cases and would not meet its expectations for customer-facing workflows. His contrast was brief: "Claude is different, it provides a really personalized feel." AJ Yawn, Partner in Charge for Product and Innovation, said Claude immediately stood out in the Bedrock lineup, and added: "The models in the Claude 3 model family felt like the first AI models that allow you to communicate like a human."

**Criterion 3: output quality.** Yawn said the firm evaluated every foundation model available on Amazon Bedrock and called Claude "the consistent top-performer." By his account it hallucinates a lot less, and its output is of significantly better quality than that of any other model the firm evaluated. He summed up the gap as "simply night and day."

**Outcome.** Armanino selected Claude on Amazon Bedrock to support its AI goals.